**Q: Must I branch on `IDENTITY_ENDPOINT` versus IMDS myself to get an Entra token for Claude? It seems brittle.**

Not if your workload already uses the Azure Identity client library. Request the Microsoft Entra token from `DefaultAzureCredential` with the scope `api://<APP_ID>/.default`, where `<APP_ID>` is the client ID of the app registration representing the Claude API audience. The library chooses the correct token endpoint on every Azure platform, and that includes AKS with Entra Workload Identity.

Then supply the token to the Anthropic SDK's identity token option for Workload Identity Federation, such as `identity_token_provider` in Python or `identityTokenProvider` in TypeScript. The SDK exchanges it for an Anthropic access token and handles refresh. Mind the `/.default` suffix: direct endpoint calls use `resource=api://<APP_ID>` without it.